**Q: We normally paste vendor IPs into our firewall config once and move on. Is that fine for the addresses Claude's browser agent uses?**

Anthropic recommends against it. The IP addresses for Claude-Agent traffic, which comes from Anthropic-hosted browsers that some Claude products such as Claude Duet use to complete tasks at a user's direction, may change over time. A one-time copy in your firewall can fall out of step with the published list. The recommended approach is to have your rules update automatically from the file at https://claude.com/.well-known/sail, taking the addresses listed under Claude-Agent. The file's publication format is described in draft-kelley-webbotauth-sail-00, which is not yet a standard and may evolve.